**Byte-stable prefix: recorded savings in the Claude Cookbook**

The Claude Cookbook guide "Cost Optimization on the Claude API" (published August 9, 2026) tested a byte-stable prefix, meaning a cached prompt whose bytes do not change between requests. Its insurance-claims agent had a cached prefix of about 13K tokens. With a timestamp at the top of the system prompt, two calls cost $0.1712. After the timestamp moved into the user turn, the same two questions cost $0.0966, which was 44% cheaper. The second call read 12,969 tokens from cache and wrote none. These figures came from one recorded run, and live results can differ.